**Q: Several MCP tunnel installs share our infrastructure (Claude Enterprise), and only one was compromised. How do I wipe the right credentials, and when do the backups go?**

Aim every command at the compromised install by using its own cluster context, name and directory. On Helm, an install with another install name uses that name in place of `mcp-tunnel`. On Docker Compose, the target is that install's own deployment directory.

The purpose of the deletion is to keep a new install from using the same certificate authority (CA) again, since the replacement tunnel needs a new CA. Backups have a condition attached: delete any backup of these credentials when no install uses the CA. A copy that you set aside as evidence for your security team is kept.